**I'm building a settings screen with an effort control and an adaptive thinking toggle. What should show for Claude Opus 4.5 versus Claude Haiku 4.5?**

Hide the adaptive thinking toggle for both, since neither model supports it. On the Claude API, each of them thinks through extended thinking, where you set thinking type `"enabled"` and a fixed `budget_tokens`. They differ on effort. Claude Opus 4.5 supports effort, used together with the thinking budget, so its screen needs a budget input and an effort control. Claude Haiku 4.5 has no effort support, which leaves the budget input as its only thinking control. Extended thinking is deprecated, but it is the setting to use on models like these two where adaptive thinking isn't available.